**Q: Our Windows users get "Sandbox required but unavailable" whenever they start a Cowork task. Where does that come from?**

It comes from two Claude Code managed settings used together: `sandbox.enabled` with `sandbox.failIfUnavailable`. On Windows, that combination makes Cowork tasks in Claude Desktop fail with "Sandbox required but unavailable".

These keys affect Cowork (local mode) because Cowork runs Claude Code on the member's computer and reads the managed settings stored there. Check the `managed-settings.json` file on the Windows machine and any Claude Code policy that your device management tool delivers. Server-managed settings from claude.ai aren't the place to look, since Cowork tasks never receive them. Claude Code's managed settings other than `cleanupPeriodDays` don't apply to Cowork when the Claude Desktop policy sets `requireCoworkFullVmSandbox` to `true`.